**How to Prepare for a Work Conversation with Cloverleaf in Claude**

The Cloverleaf integration for Claude draws on personality and strengths assessments to give coaching about colleagues. These steps follow one user from setup to a continuing plan.

1. **Check the prerequisite.** You need a Cloverleaf account with completed assessments. An account alone does not meet the requirement.

2. **Connect the account.** Connection happens through a secure browser sign-in using OAuth, and the Cloverleaf listing says that it takes seconds. There are no API keys to manage.

3. **Ask about the people involved.** You might write "Help me prep for my 1:1 with my manager," or "How should I give this feedback?" A question about one named colleague, such as "How do I work best with Dana?", also fits. As the Cloverleaf listing explains it, Claude finds the colleagues in your organization, retrieves their assessment-based insights and answers with specific, behavior-based guidance.

4. **Look at the relationship dynamics.** When the situation involves two to four people, the integration can show how they relate in that specific situation. The result is an interactive card that covers where the people align, where they may clash and what each person needs. A conversation between you and your manager sits at the lower end of that range.

5. **Continue the work afterward.** If a topic from the conversation, such as giving feedback, deserves longer attention, you can start an ongoing Cloverleaf coaching plan on it in one click.